**Q: One account keeps rewording requests to push our Claude-powered booking assistant off task. What's the expected response?**

Throttle or block it. For a non-promptable offering on Claude Platform, where the product enforces limits on what end customers can send or see, people who repeatedly try to get around the limit should be throttled or blocked.

That response is half of the monitoring guardrail. The other half is watching for replies that go past the limit, so look at what Claude returned to this account as well as what the account sent. If any reply did go beyond booking, you have found a gap in the limit. Fix it, and if you can't do so promptly, treat the offering as promptable.